**"Recommended" vs "Default" on the Effort control?**

*In Claude Desktop on third-party (3P) I see one label on some models and the other label on others. It used to say Default on all of them.*

Both labels mark the effort level that a model starts at, and they tell you who set it. Unless your configuration says otherwise, each model starts at Anthropic's recommended level, which the **Effort** control marks **Recommended**. The mark reads **Default** where your organization's `defaultModelEffort` (the default model's starting level) or `maxEffort` (a per-model cap) sets the level. Your memory fits older versions: before Claude Desktop 19.28495.1, the mark is always **Default**.